Ruby code that already sends uploaded PDFs to Claude can handle an uploaded screenshot with a one-word edit. The reference to the Claude Files API stays as it was, a `source` of type `"file"` holding the ID from `client.files.upload`. What changes is the content block's `type`, from `"document"` to `"image"`. In the example, `screenshot` is the upload result, and the Anthropic Ruby SDK must be 1.64.0 or newer, with no beta header needed.

```ruby
client.messages.create(
  model: :"claude-opus-5-6",
  max_tokens: 16000,
  messages: [{
    role: "user",
    content: [
      { type: "image", source: { type: "file", file_id: screenshot.id } },
      { type: "text", text: "Describe this screenshot." }
    ]
  }]
)
```